During code review, Fatima questions a teammate's inline title editor. Users fix typos and save again and again, and she worries that each save rewrites a large conversation file or that repeated saves leave the name in a confused state.

`rename_session()` in the Claude Agent SDK for Python (v0.1.51 or later) avoids both problems. It adds a title entry to the end of the transcript, and no file rewrite takes place. These appends are cheap and idempotent: when the function is called twice on one session, the newer title wins. There is no need to clear the old name first.

```python
from claude_agent_sdk import rename_session

def fix_typo(session_id: str, project_dir: str) -> None:
    rename_session(session_id, "Worktree CLI nameing", directory=project_dir)
    rename_session(session_id, "Worktree CLI naming brainstorm", directory=project_dir)
```

After these two calls, `list_sessions()` returns `custom_title` as "Worktree CLI naming brainstorm".